Which contract applies when a company adopts this beta on Claude Platform on AWS? Its own agreement with Anthropic does. That agreement takes in terms such as the Service Specific Terms (https://www.anthropic.com/legal/service-specific-terms), the Commercial Terms of Service (https://www.anthropic.com/legal/commercial-terms) and the Internal use only terms. The beta offered under them is Enterprise Frontier Safeguards, often shortened to EFS.